An IT operations team schedules three nightly agent runs. The first closes stale helpdesk tickets. The second compiles an uptime report and emails it. The third escalates overdue tickets and also writes a summary report. The developer needs to choose how each begins.

In Claude Managed Agents (beta), the choice is between `user.message` and `user.define_outcome`, the event that sets a task and a rubric for graded revision.

A session or scheduled run that changes records in outside systems, by filing, escalating or closing tickets, kicks off with `user.message`. That covers the first run. A run that produces an artifact such as a report, dataset or PR keeps an outcome, even when it later emails or posts the artifact, which covers the second. When a run does both, the artifact decides, so the third run also uses `user.define_outcome`.